A university library has a catalog backend in Java and a public "ask a librarian" page in PHP. The systems developer wants Claude in both, and in the Java service the calls must not block while waiting for a reply.

Anthropic has an official SDK for each language. The Java SDK is `com.anthropic:anthropic-java`, and its latest version is `3.27.0`. Asynchronous calls use `CompletableFuture`, which answers the non-blocking requirement, and the SDK follows the builder pattern.

The PHP SDK is `anthropic-ai/sdk` on Packagist, latest version `1.25.0`. It uses value objects and also follows the builder pattern, so someone moving between the two codebases meets a similar style of construction. The package names differ in form, so each is worth copying exactly: `com.anthropic:anthropic-java` for Java and `anthropic-ai/sdk` for PHP.